**Two audiences for the Salesforce MCP Server: a comparison**

The Salesforce plugin (Salesforce Headless 360), listed as Beta in the Claude marketplace, uses the Salesforce MCP Server, where MCP means Model Context Protocol. Its listing addresses two groups of users and promises each a different thing.

| | Knowledge workers | Builders |
|---|---|---|
| Focus, per the listing | Working with real Salesforce data | Changing how Salesforce is set up |
| Activities named | Ask about pipeline, summarize cases, create campaigns, draft updates, reason across accounts, opportunities and more | Configure and customize Salesforce |

A person who wants a summary of a case, or a draft update about an account, falls in the first column. Someone whose goal is to customize Salesforce for a team falls in the second. The listing says of builders that they can use the server "to move their teams faster than ever", and it describes the knowledge workers' tasks as "grounded in real Salesforce data."

One claim in the listing is made about teams in general. They can securely reach Customer 360 data and Salesforce capabilities from inside the chat, and Salesforce security, permissions and governance are honored while they do so.

A single tool list appears in the listing, not divided by audience. It has four entries: `describe`, `discover`, `dispatch` and `dispatch_readonly`.